# Worked example: adding Gmail and Drive after BigQuery

Priya administers Claude Desktop for a company that runs it on third-party inference. Months ago she connected Google's BigQuery MCP server. For that she opened **APIs & Services → Credentials** in the Google Cloud Console, chose **Create credentials → OAuth client ID**, and made a **Desktop app** client. She saved its Client ID (the value ending in `.apps.googleusercontent.com`) and its Client secret (the value starting with `GOCSPX-`). Now the operations team wants Claude to use Gmail and Drive.

**Reusing the credentials.** Google's other remote MCP servers accept the same **Client ID**, **Client secret**, and **Authorization server** values as her BigQuery entry, so she copies all three into the new entries.

**Finding what differs.** The Google Workspace servers are Gmail, Drive, Calendar, Docs, Sheets, Slides, and Chat. Each has its own URL and prerequisites, such as MCP services and APIs to enable in the Google Cloud project. Priya takes these from Google's guide at `https://developers.google.com/workspace/guides/configure-mcp-servers`.

**Updating the older client.** Under **Google Auth Platform > Clients**, she selects **Use this client for an AI-powered agent**. Had she skipped this, the Workspace servers would refuse Claude's requests even after users signed in. Her client already existed, and existing clients need the same check.

**Answering a colleague.** A teammate asks where the email content goes. Priya explains that each device talks straight to Google, tokens stay on the device, and no Google data passes through Anthropic's infrastructure. She adds that whatever Claude reads joins the conversation, which goes to the company's inference provider.